Putting a person or a custom rule in charge of tool approvals in Claude Managed Agents starts with a function of your own, here called `approve()`, that denies when nobody is attending. A TypeScript client calls it for every `agent.tool_use`, `agent.mcp_tool_use` or `agent.custom_tool_use` event awaiting a decision:

```ts
for await (const event of stream) {
  const isToolUse =
    event.type === 'agent.tool_use' ||
    event.type === 'agent.mcp_tool_use' ||
    event.type === 'agent.custom_tool_use'
  if (isToolUse && event.evaluated_permission === 'ask') {
    await client.beta.sessions.events.send(session.id, {
      events: [{ type: 'user.tool_confirmation', tool_use_id: event.id, result: (await approve(event)) ? 'allow' : 'deny' }],
    })
  }
}
```

The verdict reaches the session as a `user.tool_confirmation` event.